**Q: What does the Product Management plugin in Claude Cowork cover? Just specs?**

Spec writing is one of four areas. The Product Management plugin for Claude Cowork provides skills to write specs, synthesize research, run competitive analysis, and keep the roadmap honest. On the spec side, it ships with `/write-spec`, which interviews the product manager on a problem statement and drafts a structured PRD (product requirements document), along with other spec-writing skills that serve as a starting point. If your admin manages plugins, the Product Management plugin may not be available to you yet. For writing a PRD, a plain prompt in Cowork works without it.